The office administrator at a print shop spends Friday tidying records. A new customer needs adding along with its accounts person, two old accounts should be put away, a supplier's paper bill has to be entered with its document, and a regular has asked for a statement.

For a shop on BillingMart, the plugin's MCP server in the Claude marketplace lists tools named for each of these record types. On the client side there are `create_client`, `add_client_contact`, `archive_client` and `client_statement`. For vendors and bills there are `archive_vendor`, `create_bill` and `attach_bill_document`. The administrator can describe the chores to Claude in natural language. BillingMart states that each tool operates within the connected user's existing access rights, so her own rights set the limits.